Lena charges Claude costs back to departments, and this month the team figures add up to more than the whole company spent. She grouped the legacy Claude Enterprise cost report, `GET /v1/organizations/analytics/cost_report`, with `group_by[]=rbac_group_id`, the only case in which `rbac_group_id` is populated.

A user who belongs to several RBAC groups (teams) contributes their full usage to each group's row, so the rows overlap and their sum can exceed the organization total. For the true total, Lena runs the same query without `group_by[]`. A null `rbac_group_id` marks the single unassigned row, covering users in no group on that UTC day. IDs use the tagged `rbac_group_...` spelling, so she can pass one back as an `rbac_group_ids[]` filter value.

The report requires a Claude Enterprise plan and the `read:analytics` scope. New integrations belong on `GET /v1/organizations/analytics/cost`.